**Case sensitivity in Snowflake and MySQL**

Snowflake identifiers are uppercase by default unless they are quoted, according to the SQL dialect reference in the data-context-extractor skill, which is part of the data plugin in Anthropic's knowledge-work-plugins repository. A case-sensitive name therefore goes in double quotes:

```
"Column_Name"
```

For MySQL the reference ties case sensitivity to the operating system: table names are case-sensitive on Linux and are not case-sensitive on Windows.